`/v1/organizations/federation_issuers` holds the federation issuers that an Anthropic organization uses for workload identity federation (WIF) in the Claude Admin API. The REST path is one underscore-joined segment, whereas the Python SDK nests it as `client.beta.organization.federation.issuers`, with `create`, `list` and `archive`. The `ant` CLI nests it too: `ant beta:organization:federation:issuers create|list|archive`. API keys are rejected here. Each request needs an `org:admin` OAuth token in the `authorization: Bearer` header.